A data engineer has a working calculator program that his team starts with `python -m calculator_server`. It already speaks MCP, and he wants his Python agent to use it as it is, running as its own program, without rewriting anything.

The Claude Agent SDK for Python treats this as an external MCP server, meaning one that runs as a separate process. He describes it in the `mcp_servers` option of `ClaudeAgentOptions`. The key is the name he gives the server, and the value is a dict with `"type": "stdio"`, the `"command"` to run and, when the command needs them, `"args"`.

```python
from claude_agent_sdk import ClaudeAgentOptions

options = ClaudeAgentOptions(
    mcp_servers={
        "calculator": {
            "type": "stdio",
            "command": "python",
            "args": ["-m", "calculator_server"]
        }
    }
)
```

A server whose command takes no arguments can leave `"args"` out and give only the type and the command.